A warehouse-automation team drives its self-hosted Claude Managed Agents server entirely from its own dashboard. A developer sees no use for the console that the server also offers, and considers blocking it with a proxy rule.

A setting handles this directly. `console.serve`, whose environment variable is `CMA_CONSOLE__SERVE`, decides whether the server serves the console on your server. Its default is `true`, so the console is served until someone turns it off.

The developer sets it to `false` in the YAML settings file:

```yaml
console:
  serve: false
```

With Docker Compose, that file is `compose.config.yaml`. Running `docker compose restart cma-server` applies the edit, and `docker compose ps cma-server` should then show `healthy`.